**Worked example: correcting a staff newsletter blurb about AI Fluency for K-12 Educators**

A teacher drafts a short notice recommending a Claude Academy course to colleagues:

> "AI Fluency for K-12 Educators was made with Teach For America, a technology organization whose goal is training teachers on AI. The course helps you work faster."

The draft needs three corrections and one addition.

1. **The kind of organization.** Teach For America, Anthropic's partner on the course, is a leadership development organization, meant for people who want to co-create a more just world alongside young people in their communities.
2. **The mission.** Its mission is to find, develop, and support extraordinary leaders to transform education and expand opportunity for all children.
3. **The aim of the partnership.** Working faster covers only efficiency. Anthropic and Teach For America share a commitment to expanding AI Fluency and to empowering educators to use AI effectively, efficiently, ethically, and safely when they teach.
4. **The missing detail.** Colleagues may want to know whether teachers tried the material. Teach For America piloted the exercises directly with teachers in order to collect concrete feedback.

The revised notice reads:

> "AI Fluency for K-12 Educators on Claude Academy comes from Anthropic and Teach For America, a leadership development organization whose mission is to find, develop, and support extraordinary leaders in transforming education and expanding opportunity for all children. Teachers piloted the exercises and gave feedback. The partners want educators to use AI effectively, efficiently, ethically, and safely in their teaching practice."